When a salesperson leaves a software reseller, the sales operations lead has cleanup to do. She needs to see the person's conversations, open a few, hand some to a new host and delete the rest.

In Zoom Revenue Accelerator each step has its own OAuth scope, the permission string an app requests for an API endpoint. The granular scopes reference in the Zoom plugin, a partner-built Claude plugin in Anthropic's knowledge-work-plugins repository, lists them. Listing conversations uses `zra:read:list_conversations`, and getting conversation information uses `zra:read:conversations`. Updating a conversation's host ID uses `zra:update:conversation_host`, and deleting a conversation by ID uses `zra:delete:conversations`. Each also has an `:admin` form:

```
zra:read:list_conversations:admin
zra:read:conversations:admin
zra:update:conversation_host:admin
zra:delete:conversations:admin
```

Spelling matters: the information and delete scopes use the plural `conversations`, while the host scope uses `conversation_host`.